On Amazon Bedrock, a theater's agent updates seating charts by clicking around an old box-office program. It works with Claude Sonnet 5.5 and a `tools` entry of type `computer_20251124`. The developer assumes Bedrock tolerates that tool for every model, moves to Claude Sonnet 5.6, and gets a 400.

Support for this earlier computer tool depends on both the model and the platform. Amazon Bedrock still accepts `computer_20251124` for Claude Sonnet 5.5, even though the same model rejects it on the Claude API and Google Cloud. For Claude Opus 5.6 and Claude Sonnet 5.6, the tool returns a 400 on Amazon Bedrock as well.

Wherever the earlier tool is rejected, the request declares the newer toolset:

```json
{"tools": [{"type": "computer_toolset_20260801"}]}
```

The theater's agent needs this entry for Claude Sonnet 5.6, and would also need it to run Claude Sonnet 5.5 on the Claude API or Google Cloud.